A person who wants to consult their Treblle incidents, specifications or governance reports from Claude can find a plugin for that purpose in the Claude plugin marketplace. The same plugin also reaches the user's Treblle APIs, requests, endpoints and customers, and every one of these is available on a read-only basis. Its name in the marketplace is Treblle.